Lucía leads a small newsroom whose Slack consists almost entirely of private channels, one per story. She wants to trial Claude with a few editors and reaches the last setup screen unsure what to select.

That screen is the launch step of Claude Tag, the feature on Team and Enterprise plans that has Claude working in Slack channels. Launching does two jobs: it adds Claude to channels and it turns Claude Tag on. The step asks for at least one public channel, so a list of private ones doesn't satisfy it.

Lucía can pick any public channel that already exists, or create a new public Slack channel just for the pilot. As the organization's Owner, she selects it at `claude.ai/admin-settings/claude-tag` and clicks **Launch Claude Tag**, which saves her choices. The same channel can serve afterward as the place to verify that setup worked.